**User switches teams mid-conversation. Can I change the team key in session metadata?**
*Our self-hosted Claude Managed Agents server forwards that key to get short-lived gateway tokens.*

No, a forwarded key is fixed for that session. When a self-hosted Claude Managed Agents server forwards session metadata keys to obtain short-lived gateway tokens, you set those keys when you create the session. Any later session update that adds, changes, or removes one of them returns a `400` error. Deleting the key and adding it back fails for the same reason. Settle the values of all forwarded keys before the create call, and create a new session when a different value is needed.